**Invalid tool JSON appeared after a streaming change: what caused it?**

A team may start seeing parse and validation failures in client code soon after switching a Claude API tool to unbuffered input, and suspect that the switch corrupts arguments. It does not. Under default buffering, the identical faulty parameter would have reached them from the server as one string value. The visible difference is that the failure now lands on the client, which is the effect of setting `eager_input_streaming: true`.